**Q: I'm logging browser tool calls from the Claude Messages API. What can the ID look like, and can I tell who made the call?**

On the tool use blocks for the browser actions `file_upload`, `find`, `form_input` and `get_page_text`, `id` is a string that matches this pattern:

```
^[a-zA-Z0-9_-]+$
```

That means one or more characters, drawn only from ASCII letters, digits, underscores and hyphens. Spaces, dots and slashes do not match.

To see who made the call, read the block's `caller` field, whose type is `ToolUseCaller`. It identifies which party invoked the tool call. That party is either the model directly or a server tool acting on the model's behalf. All four of these browser blocks include both `id` and `caller`.